`/ip-legal:infringement-triage`, a skill in Anthropic's claude-for-legal repository, includes a preemption check in its trade secret mode. Claude is told to flag preemption where state tort claims, such as unfair competition, conversion or breach of confidence, might be preempted by the UTSA, the state-level trade secret law that the skill applies alongside the federal Defend Trade Secrets Act. The skill notes that jurisdictions differ: some preserve contract claims, while others preempt most tort claims addressing the same facts.